Speaker briefings for a large conference come from a job that gives Claude server tools, which the API runs itself instead of handing the call to the application. One night a follow-up request fails partway through a briefing, and the developer wonders whether resending it is harmless.

The job relies on Resumable Messages, the Claude API beta (header `resumption-2026-10-08`) that continues a paused turn when the client sends back a resumption token. Retrying a failed resuming request has two consequences. The retry can run server tools again, so work that those tools already did may be repeated. The retry is also billed if the API serves it, like any other request of the turn. The developer should check Resumable Messages troubleshooting for the failure before resending, expect that tool activity may repeat, and count retries against the budget set for the turn.